Students using a language-practice app can tap any old message and fix its spelling. The app overwrites that message in the stored history and carries on. The developer is about to move from Claude Fable 5.1 to Claude Fable 5.2 and wonders whether such a small correction matters.

It does. On Claude Fable 5.2 and Claude Mythos 5.2, the Claude API runs a prefix check, which tests whether anything before a thinking block (the model's stored reasoning) has changed since the block was produced. The check covers the `system` prompt, the `tools`, and every earlier message. Editing an earlier turn invalidates the thinking blocks that follow it.

A failed check returns a 400 error, which is a breaking change from Claude Fable 5.1. To pass, the app should only add to `messages`, leaving earlier entries untouched, and hold `system` and `tools` constant for the whole conversation.